An Admin API key, one of the credentials accepted by the Claude Code Analytics API, can't be created from an individual Claude Console account. The account must first set up an organization. That step happens in the Claude Console on the Organization settings page, found at `platform.claude.com/settings/organization`.